The Benchling integration for Claude relies on Claude's ability to use remote connectors. It is the link between Claude and data on the Benchling R&D platform, such as experiments, notebooks, and structured records. Benchling remote MCP must be enabled for the customer's Benchling tenant as one of the criteria for using the integration.